In September 2026, Paul, a bookkeeper on a Windows PC, found that Cowork in Claude Desktop could no longer reach his invoice folder. He pasted file contents in by hand and kept checking for a new app version.

The fix came from Windows. The Claude Desktop changelog reported on 2026-09-14 that Microsoft had released a Windows update resolving the issue where Cowork could not reach your files on Windows PCs. The steps were to install the latest Windows update and restart the PC; no Claude Desktop update was needed. The fix depends on the Windows version:

- Windows 11 24H2 and 25H2: KB5129195
- Windows 11 23H2: KB5129242
- Windows 10 21H2 and 22H2: KB5129236

Paul's PC runs Windows 11 23H2, so KB5129242 followed by a restart is the fix for him.